A coding agent built on Claude Sonnet 5.5 may finish one piece of a multipart job and ask permission to go on, request sign-off on its plan, or pose a question it was able to resolve alone. Before anything else, try raising the effort level, the setting that mainly governs the model's thinking. These early check-ins sometimes occur when effort is `low` or `medium`.